The Usage API, served at `/v1/organizations/usage_report/messages`, is one of the two endpoints of Claude Platform's legacy Usage and Cost API. It shows how many tokens an organization consumed, with breakdowns by model, workspace and service tier. Its counts cover four token types: uncached input, cached input, cache creation and output. The endpoint is supported for Claude Console organizations and requires Admin API credentials; Claude Enterprise organizations can't call it. For new integrations, Anthropic points to the Usage and Cost Analytics API, which is in beta.